**Q: We're the customer this time, and the vendor's DPA says nothing about who else touches our data or about audits. How does the dpa-review skill handle that side?**

When your company is the controller, the dpa-review skill in the privacy-legal plugin of Anthropic's claude-for-legal repository has Claude run a protective review against the controller-side playbook. Its working view is that vendor DPAs (Data Processing Agreements) try to give the controller nothing. A missing subprocessor list means you don't know who touches your data, so the skill requires a published current list plus advance notice as the playbook specifies. With no audit rights at all you can't verify anything, and the skill requires at minimum an independent audit report, again per the playbook.